**Two kinds of span in Anthropic SDK tracing**

Anthropic SDK tracing with OpenTelemetry covers two kinds of work, each recorded as a span (the OpenTelemetry record of a single operation):

- **Requests.** Every request that the SDK sends can have its own span.
- **Tool uses.** Every tool use that the tool runner runs can have its own span.

The second kind is tied to the tool runner: the tool uses it describes are the ones that the tool runner executes. Both kinds can be viewed in an observability platform.